Gradient Labs uses Claude across four key capabilities, as listed in Anthropic's case study. In intent classification and reasoning, Claude analyzes a customer query and picks the response path using the company's knowledge graph. In standard operating procedure execution, it follows complex multi-step processes, determining next steps and using relevant tools. In response generation, it writes natural, human-like replies in the quality and tone required for regulated financial institutions. In knowledge graph integration, it interprets queries within the company's knowledge base to give accurate, contextual answers.